# Timeline: the retirement of the [Retiring] Intuit QuickBooks connector for Claude

[Retiring] Intuit QuickBooks is a connector in the Claude marketplace that lets Claude work with a business's QuickBooks data. Its listing announces a shutdown in two dated stages and tells users how to move to a replacement.

**The move to a replacement.** The listing gives three steps in a fixed order.

1. Connect the replacement. Anyone who wants to keep using QuickBooks in Claude connects the connector named Intuit QuickBooks. Accountants are directed to a different one, Intuit Accountant Suite [Beta].
2. Once that connection is in place, migrate automations and skills.
3. Disconnect from [Retiring] Intuit QuickBooks as the last step.

**Dec 22, 2026.** On this date the connector will be removed from the directory.

**January 2027.** The connector will stop working. The listing names the month and gives no specific day.

The two dates mark separate events. Removal from the directory comes first, in December, and the end of operation follows in January.

The shutdown affects more than reports, because the connector also acts on QuickBooks data. It can create, update, send, duplicate and schedule invoices and estimates. It adds customers and products, and it generates and sends payment links and reminders. According to the listing, a clear preview and the user's confirmation always come before anything is sent.